**Q: My call to a Claude API beta endpoint failed with a message about a host not being allowed for my credential. What is that error telling me?**

That is the error code `credential_host_not_allowed`, which the Claude API beta reference lists under HTTP status 400. It means the request includes a host that no credential may reach. The restriction covers all credentials, so it is different from `credential_host_restricted`, a separate 400 code that comes from a network rule belonging to your organization.

The details object for this error is `BetaCredentialHostNotAllowedErrorDetails`, and its one field repeats the code:

```json
{ "error_code": "credential_host_not_allowed" }
```